The example Claude Cowork prompt for variance commentary reads:

```
Draft this month's variance commentary for the monthly review. Compare actuals to last month and to budget, and for every line that moved more than 10% or $50K explain what moved and why, in plain English for a leadership audience. Write it to the close folder.
```

It asks Cowork for two comparisons, against last month and against budget. It also sets a threshold for which lines get explained, names leadership as the readers, and sends the draft to the close folder. The prompt works without the Finance plugin.